During a cost crunch last quarter, the developer of an internal HR-policy chatbot turned on several savings measures for its Claude API calls. The crunch is over, and a cleanup ticket now proposes rolling all of them back as temporary, including the caching of prompts.

Prompt caching should be taken off that ticket. It is a free win, a cost lever that lowers what you pay without lowering output quality, and it is meant to stay on permanently. Removing it gives up the saving and restores no quality, because caching never took any away.

The measures that deserve review are tradeoffs: budgets, effort, model choice and multi-model architectures. Those exchange cost for intelligence and change what the model can do, so the developer can weigh them again on cost per answered question. Caching remains enabled whatever that review decides.